Anthropic's changelog entry "Fast mode now supports Claude Opus 4.7" is dated May 12, 2026. It announced that fast mode, a research preview that generates output much faster at premium pricing, had added Claude Opus 4.7 as a supported model. The entry carried the label Beta and listed API as its account type.